The refresh notice produced by the legal-hold skill of Anthropic's litigation-legal plugin (claude-for-legal repository) resembles the original hold notice but opens with "This is a reaffirmation of the legal hold originally issued [date]." It lists the current scope, amended if needed, and asks recipients to acknowledge again. The `--refresh` mode saves it under the next version number, adds a `history.md` entry, and updates `last_refresh`, `next_refresh` and, when it has changed, the `custodians` list in `_log.yaml`.

```
~/.claude/plugins/config/claude-for-legal/litigation-legal/matters/[slug]/legal-hold-v[N].docx
```